If a trial's primary efficacy endpoint is continuous, such as a mean change from baseline, the protocol needs a treatment difference adjusted for baseline value, age, sex and stratification factors. Drafts from the clinical-trial-protocol skill (Anthropic's anthropics/healthcare repository) report that difference together with least squares means, a 95% CI, a two-sided p-value and an effect size. They obtain these from `Y = Treatment + Baseline_Value + Age + Sex + [Stratification_Factors] + Error`, an analysis of covariance, or ANCOVA.